Yusuf merged a small change to one package in a multi-package SDK repository, labeled so that it needed no release note. A release went out, and that package wasn't in it. He wants to know why his change hasn't shipped.

The `CLAUDE.md` of anthropics/anthropic-sdk-typescript describes this case. Where PRs add changelog entries and `.version-manifest.json` lists several packages, each package has its own `CHANGELOG.md` and its own `.changelog/` directory of pending entries. A PR adds an entry to every package it changes.

A release leaves out any package whose `.changelog/` holds no file. Yusuf's PR carried the `skip-changelog` label, so it added nothing to that directory. A change merged this way ships only once another change has added an entry for the same package, and his will wait until that happens.